**Q: My team reaches Claude through our cloud providers, partly Amazon Bedrock and partly Google Cloud, with zero data retention. What do we need for covered models, and where does the stored data end up?**

On both platforms, retention has to be enabled before you can access covered models, which are Mythos-class models and similar future models that Anthropic designates. Their prompts and outputs are kept for 30 days.

The retained data remains with the cloud provider. With Amazon Bedrock it stays in AWS, and with Google Cloud's Agent Platform it stays in GCP. For details, consult each provider's own documentation: AWS Bedrock's for the first, Google Cloud's Agent Platform documentation for the second.